**Compaction on the Claude API: what does it act on, and what do I lose?**

Compaction acts on the whole conversation in the current context window. It distills that content into a summary so the agent can keep going when the conversation gets long. Because its scope is everything in the window, it addresses all in-session growth: user messages, the model's reasoning and tool results alike.

The cost is verbatim detail. Exact text is compressed into the summary, and obscure specifics may be lost. You configure it as a `context_management` edit, shown here in Python with a demonstration threshold and the betas used when it runs alongside tool-result clearing:

```python
betas = ["context-management-2025-06-27", "compact-2026-01-12"]
context_management = {
    "edits": [{
        "type": "compact_20260112",
        "trigger": {"type": "input_tokens", "value": 180_000},
    }]
}
```